**Q: Before I move from the Claude Science app to Claude, I'd like to know what gets left behind. Also, why don't I see the code Claude ran in my moved chats?**

These items stay where they are and don't come over from the standalone Claude Science app: older versions of files, files that look like credentials, files you hid, bookmarks, side chats, unsent comments, other tools' results, helper agents' replies, and earlier versions of messages you edited. If you still have app access, copy any bookmark, side chat or unsent comment text you want to keep.

The code usually isn't lost. Most code Claude ran arrives as separate files in the project, together with what it printed, rather than appearing in the chats. Organizations with HIPAA compliance enabled don't get the printed output, unless something that comes over repeats it.